**`clear_at` accepts one role and two strings**

`clear_at` decides whether a mid-conversation system message in the Claude Messages API keeps rendering (`"never"`, the default) or stops once a later user message exists (`"next_user_message"`). It is in beta and needs the header `mid-conversation-system-clear-at-2026-08-21`. On a user or assistant message the field is invalid, and any third value is invalid too. The two mistakes return these errors, in that order:

```text
messages.3.clear_at: clear_at is only permitted on role 'system' messages
messages.3.clear_at: Input should be 'next_user_message' or 'never'
```